A user who goes quiet for a while and then sends another message can continue the same self-hosted Claude Managed Agents session (beta), even though the worker has already let it go. The session remained open, so the new event gets it claimed, either by the earlier worker or by another, with a fresh download of the memory stores. What released the session was the worker's idle limit. It is one of three triggers for a worker to finish with a session; the other two are the session ending and you stopping its work item.